Dana pushed a device management profile telling Claude Desktop on 3P to use its built-in SSH library for Code sessions. Weeks later her company began delivering configuration through the Admin Console, and her choice stopped taking effect, although nobody had entered an SSH engine setting in the console.

The omission is the cause. For the `sshTransport` key, which selects the SSH connection engine (`auto`, `system-openssh` or `builtin`), a bootstrap server or the Admin Console that leaves the key out still overrides the value set by device management. With the key unset, Code normally connects with OpenSSH.

The fix is to set `sshTransport` everywhere settings are managed. Dana keeps `builtin` in the device profile and sets `builtin` in the Admin Console as well. An organization that delivers configuration from a bootstrap server would include the key in that server's response.